Brewers using a home-brewing assistant ask everything from "what does IBU stand for?" to why a batch stalled mid-fermentation. The developer wants Claude Sonnet 5.5 to reason more on diagnostics, and keeps pasting "think harder" into prompts.

Claude Sonnet 5.5 uses adaptive thinking by default, meaning Claude determines when and how much to think. Where adaptive thinking is available, the effort parameter is the recommended way to control thinking depth. Higher levels make Claude think more readily and at greater length. Lower levels let it skip thinking entirely on simpler problems.

So the diagnostic screen can send `output_config={"effort": "high"}` through the Python SDK, and the glossary screen can send `output_config={"effort": "low"}`, where a definition may come back with no thinking at all. Thinking counts toward `max_tokens` even when its content isn't returned, so leave room for both reasoning and reply.